A board-game rules assistant hands its cloud provider's signed identity token to Anthropic in place of an API key. Its developer plans to save whatever comes back in a config file and reuse it across all of the company's projects.

That plan does not suit the token that Workload Identity Federation returns. Anthropic first validates the workload's JWT (the signed token) against trust rules configured in the Claude Console. It then issues an access token, beginning `sk-ant-oat01-`, with three properties:

- It is short-lived.
- It is bound to a service account, a named non-human identity in the Anthropic organization.
- It is scoped to exactly one workspace.

Nothing needs to be saved. The SDK posts the JWT to `POST /v1/oauth/token`, sends the access token on every Claude API request, and reruns the exchange before the token expires.